**What's the right way to deliver the per-session credential to a production worker container? I'm on a self-hosted Claude Managed Agents server and would have guessed an environment variable.**

Use a file. The credential is the work item's secret, which the server accepts for a single session. Where the standard self-hosted sandbox setup puts it in `ANTHROPIC_WORK_SECRET`, you do this instead:

1. Write the secret to a file that only the container's user can read.
2. Set `ANTHROPIC_WORK_SECRET_FILE` to that file's path.

One way to get it there is through standard input. Your launcher pipes the secret to the container, and the container saves it to the file first and starts the worker afterward. The only variable involved then holds a path, not the secret.